A developer adapting an open-source teaching tool wants to know whether the rules for filling in a science lesson's data file also control how the printed pages look. They do not. In Anthropic's GitHub repository anthropics/k12-teacher-skills, the `k12-lesson-differentiation` skill adapts an existing lesson into tiered versions for students below, at and above proficiency level. Its science reference file, `science.md`, defines a science mapping of which lesson content goes in which field. Every path of the skill writes this mapping into `differentiation.json`, a step numbered 5a. Beyond that, the mapping decides content and which page carries it, never layout. The developer can read it to learn that the anchoring phenomenon belongs in `shared.anchor_task`, but will find no layout decisions there.